When Claude API spending rises, a natural question is which key accounts for the increase. Arranging consumption and spending figures key by key helps answer it. That arrangement became available on December 4, 2024, as the ability to group by API key on the Usage and Cost pages of the Developer Console.